**Entra ID email-like attributes that matter for Claude**

Four Microsoft Entra ID attributes can each hold a different address for one user:

- `userPrincipalName`: the default SCIM `userName` mapping, which may be in employee ID format
- `mail`: the standard email, commonly used by the OIDC or SAML email claim
- `proxyAddresses`: commonly used for the Exchange / M365 primary address
- `otherMails`: alternative contact emails, which may contain aliases or secondary addresses

For Claude Enterprise plans and Console organizations using SCIM provisioning, access is blocked when SCIM reads one of these and SSO sends another, because Claude needs an exact email match.